**Won't enabling web search make Claude hit the web on every single message, even "hello"?**

It won't. Including the web search tool in a Claude API request makes search available, and the model chooses whether to use it. A supported model such as Claude Opus 5.6 replies directly, with no search, when stable knowledge is enough. That covers established facts, math, science fundamentals and coding concepts. It also covers creative writing and brainstorming, analysis of content that is already in the conversation, and conversational turns such as greetings. So "hello", a request for a short poem, or a question about text the user pasted earlier gets a direct answer. Searches go to information that is current, changing or outside the training data, including explicit requests to look something up.